With the sandbox manager shut down and the servers still up, a developer at a ski-resort operator has a new proxy ready for the lift-report agents. The cluster is on 0.16.0 with an upgrade pending, so two sets of configuration files exist, and it's unclear which one to edit.

For the Kubernetes dispatcher in self-hosted Claude Managed Agents, the component that manages sandboxes, the answer is both. The steps for upgrades from 0.16.0 or earlier run in this order:

1. Set up the new proxy or address, then read a session through it. Go on only if the request returns `200`.
2. Add any dispatcher settings to the sandbox values files of the old release and of the new one.
3. Apply them using the chart of the release that is currently running.
4. Resolve any `.spec.replicas` conflict that comes up.

The dispatcher stays stopped until the settings have applied.